A student carrying four cases through exam season keeps due dates on sticky notes and dreads missing one. A client has just been served, and she hopes software can tell her when the response is due.

The `/deadlines` command in Claude for Law School Clinics, a plugin in Anthropic's anthropics/claude-for-legal repository, solves half of her problem. It tracks case deadlines: she adds them, sees a rollup across cases, and gets warnings at 14, 7, 3 and 1 days, plus flags for anything overdue.

The other half stays with her. `/deadlines` doesn't calculate deadlines from triggering events, and the plugin's README says the student does the math per local rules. She works out the response date under those rules first and then adds it for tracking.